**How many times does the Anthropic SDK retry, and should an async tool loop change it?**

*Python. Background tool call in progress, the Claude API gets briefly overloaded, my loop dies. Do I need to write retry logic from scratch?*

The SDK client already retries: by default it tries a failed request again 2 times. For an async tool loop, which calls the Messages API directly while a slow tool runs in the background, you can raise that limit when you create the client:

```python
import anthropic

client = anthropic.Anthropic(max_retries=10)
```

With `max_retries=10`, the client retries a failed request up to 10 times. Anthropic's async tool loop tutorial uses this setting so that a short API overload doesn't end the loop in the middle of a running call.